`dotnet add package Anthropic` is the command that installs Anthropic's official C# SDK for the Claude API into a .NET project. Once the package reference is in place, the client class `AnthropicClient` becomes available from the `Anthropic` namespace, so a file that creates a client begins with `using Anthropic;`.

```bash
dotnet add package Anthropic
```

```csharp
using Anthropic;

AnthropicClient client = new();
```